Forty garages feed a city parking app, and its developer has a plan for staying under rate limits: let Claude check all forty in a single script, on the theory that one script counts as one call.

The scripted approach is programmatic tool calling on the Claude API, where Claude's code calls tools from inside a code execution container (`code_execution_20260120` or later). It suits this fan-out job, since forty lookups avoid forty model round trips. The rate-limit theory is wrong, though. Programmatic tool calls fall under the same rate limits as regular tool calls, and each call made from code execution counts individually.

```python
for garage in garages:
    print(await check_spaces({"garage": garage}))
```

With forty entries in `garages`, this loop counts as forty tool calls toward those limits, so capacity planning should start from forty.